**Q: I assumed that taking someone off our Claude Team plan works like canceling, where people keep using Claude through the end of the billing period. A contractor has a week of work left. Can I remove her now and let her finish?**

The two actions have different timing. Removing a member from a Claude Team plan ends that member's access immediately. Canceling the organization's subscription leaves the team's access in place until the end of the current billing cycle. If your contractor needs Claude for another week, wait until her work is done before removing her. When you do remove her, you receive a prorated credit for the current billing cycle if she occupied an additional seat beyond the five members included by default.